Lucía, a freelance web developer, pays for Claude Pro and uses Claude Code from that account. Curious about where her sessions are handled, she finds Anthropic's statement that traffic may be routed to select countries in the US, Europe, Asia and Australia, with data stored in the US, and she takes it as her answer.

That statement was written for a different group of products. Anthropic's description of server location and traffic routing there covers commercial products such as Claude Enterprise and the Anthropic API. Consumer products are covered by a separate Anthropic Privacy Center article. They include Claude Free, Pro and Max, and also Claude Code when it is used by accounts on those plans. Because Lucía runs Claude Code through a Pro account, the consumer article is the one she should read.